**`triple_click` (Claude beta browser toolset)**

`triple_click` is an action in the browser toolset of the Claude beta Messages API. It performs a triple left-click either at a viewport coordinate or on an element identified by reference, and this typically selects a line or paragraph. Element references come from a prior `read_page` or `find` result. The input type is `BetaBrowserTripleClickInput`, and `BetaBrowserTripleClickConfig` holds the action's config overrides.